People troubleshooting their cars with a DIY repair chat complain about clutter. The assistant pauses to note that it said "bolt" earlier when "screw" was more exact, even though the repair steps are unchanged. The developer still wants it to speak up when a torque figure was wrong.

Claude Opus 5 narrates corrections to its earlier statements more than prior models do, which can be undesirable in user-facing products. A prompt can restrict the narration to corrections that matter:

```text
Only correct an earlier statement when the error would change the user's code, conclusions, or decisions. State corrections plainly and briefly, then continue the task. For slips that change nothing for the user, make the fix and move on without noting it.
```

A wrong torque figure changes what the user does, so it qualifies for a short, plain correction. The wording slip is simply fixed without comment.